**How to look for a French business with the pagesjaunes plugin for Claude**

These steps follow what the pagesjaunes listing in the Claude marketplace says the plugin does. The example user needs a plumber in France.

1. **Add the plugin.** Open the pagesjaunes listing in the Claude marketplace, which appears under the tagline "Find the right local professional in France", and select "Add to Claude".

2. **Describe the need.** Write the request in the conversation, for instance that a plumber is needed nearby. A plumber falls under tradespeople, one of the categories that the listing names together with restaurants, hotels, shops and services.

3. **Read the selection.** According to the listing, the result is a set of the French businesses most relevant to what was described, located near the user.

4. **Compare the candidates.** The listing states that opening hours, reviews, photos, contact details and practical information can all be checked. For the plumber, that could mean looking at the reviews first and then at the hours.

5. **Move on to getting in touch.** By the listing's account, the user goes from the first search through to contact without leaving the Claude conversation.

The same sequence applies to a request for a restaurant, a hotel or a shop in France. The plugin's tools are `search_businesses`, `search_businessesId_by_name` and `get_business_details_and_phone`.